A 3D printing support bot has a materials specialist that may read only `example.com`. During a live conversation, the developer adds `example.org` to the running session's site list, and the specialist still cannot open it.

This is how Claude Managed Agents (beta, header `managed-agents-2026-04-01`) treats multiagent sessions. The specialist is an agent listed in the `predefined_agents` list of `subagents`. Such an agent's own `allowed_domains` and `blocked_domains` stay as its agent definition had them when the session was created. Updating the session's tools on an idle session changes the lists of the session's agent, and threads apply them from their next turn, but the specialist's own lists are untouched.

A host must be covered by every `allowed_domains` list that applies to a thread. The specialist's own list still names only `example.com`, so `example.org` remains out of its reach in this session.